Permission policies, credential vaults, and the egress gateway are three controls that can be combined with risk detection in self-hosted Claude Managed Agents. Permission policies decide each tool call before it runs. Credential vaults keep credentials out of the agent's prompt and sandbox. The egress gateway limits the hosts that sandboxes can reach. Risk detection adds a daily review by Claude Haiku 5.5 of what agents did in their sessions.